**Reading `"resultType": "input_required"` in an MCP response**

A Model Context Protocol (MCP) client that finds `"resultType": "input_required"` inside a JSON-RPC `result` has been told that the server cannot complete the request without more input. The result may contain `inputRequests`, a map of requests the client must fulfill, and it may contain `requestState`, a string only the server understands. Each of those fields is marked optional. In the Multi Round-Trip Requests (MRTR) pattern of the 2026-07-28 specification, this kind of `Result` is called `InputRequiredResult`.